Test fixtures for an accounting-software vendor come from a background Java job that asks Claude for huge synthetic ledgers. Each ledger hits the output limit, so a script glues several partial answers together, and the seams break the totals.

For Message Batches, the Claude API's asynchronous request route, the beta `output-300k-2026-03-24` raises the `max_tokens` cap to 300,000 on supported models. Claude Opus 5.6 and Claude Sonnet 5.6 are not supported, so a job on either one needs a different, supported model to use this beta. In the Claude Java SDK:

```java
import com.anthropic.models.beta.messages.batches.BatchCreateParams;

client.beta().messages().batches().create(BatchCreateParams.builder()
    .addBeta("output-300k-2026-03-24")
    .addRequest(BatchCreateParams.Request.builder()
        .customId("ledger-1")
        .params(BatchCreateParams.Request.Params.builder()
            .model(supportedModel)
            .maxTokens(300000L)
            .addUserMessage("Generate a year of sample ledger entries")
            .build())
        .build())
    .build());
```

`supportedModel` stands for the ID of a model that supports the beta. The `.addBeta(...)` call belongs on the outer builder.